**A speed setting to review before leaving Claude Opus 5.5**

One pre-migration task is to find every request in your codebase that opts into fast mode and confirm that fast mode is offered for it on Claude Opus 5.6. Skipping this can produce failures, because asking for the mode when it's unavailable results in an error on that model. Update the affected requests before changing the model. The setting to search for is `speed: "fast"`.